When someone leaves a session, their video should be detached, says the event-handling guide of the partner-built Zoom plugin for the Zoom Video SDK for Web. The guide's key point reads "Clean up on `user-removed`", with the instruction "Detach their video". The signal for that work is therefore the `user-removed` event, whose handler in the guide also removes the person's interface elements through an application helper.

```javascript
client.on('user-removed', (payload) => {
  payload.forEach(user => {
    removeParticipantUI(user.userId);
    // Clean up their video
    stream.detachVideo(user.userId).catch(() => {});
  });
});
```